**The `Bootstrap skill failed to load` log record**

`Bootstrap skill failed to load` is the warning log record that Claude for M365 (the Claude Office add-ins on third-party platform deployments) sends to your OpenTelemetry collector for each admin-provisioned skill that fails. It doesn't name the skill. Its `reason` now holds one of a fixed set of values, such as `http_error` or `sha256_mismatch`; earlier versions sent the error's text. A failed skill keeps the pane's existing copy until a later load succeeds, but only in memory: reload the pane while the file still fails, and the skill is missing until it loads.